**`ThinkingTypes`: read each key on its own**

`ThinkingTypes` is the Claude Models API object that says which `thinking.type` values a model accepts on requests. Each of its keys should be read on its own. For example, `enabled` can be false while `disabled` is true. The excerpt below shows that combination, with each key holding a `CapabilitySupport` object, whose single field is the boolean `supported`.

```json
{
  "disabled": { "supported": true },
  "enabled": { "supported": false }
}
```